Create Bundle Credential, part of Anthropic's beta organization API for Claude Tag, adds a credential to a Bundle:

```
POST /v1/organizations/claude_tag/bundles/{bundle_id}/credentials
```

Two limits apply to the secret that the request carries. It is not tried against the service that it is meant for, and no response returns it.